# FAQ: the Claude desktop app says "Disabled by your organization"

**Why is my computer grayed out in the Code tab?**
Your organization has set `disableDesktopLocalSessions` to `true` in its managed settings. This key turns off on-device Code sessions in the Claude desktop app, for deployments where work should happen on remote machines over SSH. In the environment selector, the entry for your computer becomes unselectable and carries the tooltip **Disabled by your organization**. The key requires Claude Desktop v1.37937.0 or later.

**Is WSL affected on Windows?**
The WSL entry is grayed out in the same way. Whether WSL sessions run on a managed device at all is a separate matter, governed separately from this key.

**Where does a new session start?**
If an SSH connection is configured, new sessions default to the first one.

**My earlier local sessions are still in the list. Can I pick one up again?**
No. They stay listed, but they can't continue, since the app refuses to resume a session on the device just as it refuses to start one.

**Can I add an SSH connection that points back at my own machine?**
The app counts that as a session on the device and refuses it too.

**What still works?**
SSH sessions to other hosts and cloud sessions are unaffected. The Claude Code terminal CLI ignores this key altogether, because the desktop app is what reads it.

**Is this the normal state of the app?**
It is not. The key is unset by default, and in that state local sessions are available.